A true-crime podcast's script assistant occasionally gets a refusal from Claude Sonnet 5.5, and a producer then pastes the prompt into another model by hand. The developer wants that handover automated on Claude Models on Google Cloud (Anthropic managed).

Server-side `fallbacks` fits. The field is in beta on this platform, and that includes the `"default"` form on Claude Sonnet 5.5:

```json
"fallbacks": "default"
```

The `"default"` form uses the beta `server-side-fallback-2026-07-01`. The array form accepts either that beta or `server-side-fallback-2026-06-01`.

The code should also prepare for the API rejecting the field. In that case the assistant drops `fallbacks` from its requests and uses the SDK's `BetaRefusalFallbackMiddleware` instead. Building both paths at the start, with one switch between them, keeps a rejected field from stopping the producers' work.